A freelance web developer named Tomás keeps a client's site running, and the project is a mix of file types. Besides ordinary Ruby source, the folders contain files ending in `.erb`, `.rake` and `.ru`. Before adding Ruby tooling to Claude Code, he asked whether it would cover only the main source files or the others too.

The ruby-lsp plugin, a Ruby language server for Claude Code kept in Anthropic's claude-plugins-official repository, lists five supported extensions in its README:

- `.rb`
- `.rake`
- `.gemspec`
- `.ru`
- `.erb`

Tomás can answer his question by comparing the endings in his project with that list. His `.erb`, `.rake` and `.ru` files all appear on it alongside `.rb`, and so would a `.gemspec` file if the project had one.